# Hooks and permission decisions in Claude Code 2.1.89

Hooks in Claude Code are tied to named events, such as `PreToolUse`. Version 2.1.89, released April 1, 2026, extended what hooks could say about a tool call and changed how their output reached the model.

## Postponing a decision

The release gave `PreToolUse` hooks a new permission decision, `"defer"`. Its purpose was to let a headless session, one run with `-p`, stop at a tool call and pick up later. When the session was resumed with `-p --resume`, the hook re-evaluated the call.

## Reacting to a denial

Auto mode uses a classifier that can deny an action. The new `PermissionDenied` hook fired after such a classifier denial. To tell the model that it could try again, the hook returned:

```
{retry: true}
```

People at the terminal got their own route in the same release. A command denied in auto mode began to raise a notification and to appear in the Recent tab of `/permissions`, where pressing `r` retried it.

The two mechanisms act at different moments. A `"defer"` decision comes from a `PreToolUse` hook and pauses a headless session at the call, while `PermissionDenied` runs after the auto mode classifier has already refused.

## Large output

Hook output also gained a size threshold. Anything over 10,000 characters was written to disk, and what was provided in its place was a file path plus a preview of 2,000 characters. A hook that printed 15,000 characters, for instance, no longer had its full text injected directly into context.